A developer of a travel-planning assistant adds a field to the thinking settings in his Claude API requests. The response is a 400:

```
block_binding: Extra inputs are not permitted
```

The field, `thinking.block_binding`, belongs to a beta of thinking binding controls, and it is rejected unless the request carries that beta's header:

```
anthropic-beta: thinking-binding-controls-2026-08-01
```

What he does next depends on the platform. Where the controls beta is offered, he sends the header with each request that uses `block_binding`. Elsewhere he removes `block_binding` and relies on strip-and-retry. That means that after an `Invalid signature in thinking block` error he removes the named thinking block and all later ones, then resends. He removes every thinking block if the history holds `role: "system"` messages or two same-role messages in a row.